**Compare config across levels** is a feature of the **Config** page in Claude for Government. It shows which level turns the **Claude Code** switch off: the tenant, the organization, or a directory group. That switch, under Product availability, enables the Claude Code command-line tool, which is in early access. The comparison helps when Claude Code exits with a 403 message saying `Claude Code may not be enabled for your organization`, because the switch has to be fixed at the level responsible.